A brewery's batch-costing assistant produces Excel workbooks using the head brewer's own costing procedure. The developer assumes that ready-made and in-house capabilities need separate agents that hand work to each other.

A single agent in Claude Managed Agents (beta, header `anthropic-beta: managed-agents-2026-04-01`) can carry both. The CreateAgent body has a top-level `skills` array, and the `type` of each entry says where the skill comes from: `anthropic` for an Anthropic skill and `custom` for the developer's own.

```json
{
  "name": "Batch costing",
  "model": "claude-opus-5-6",
  "skills": [
    { "type": "anthropic", "skill_id": "xlsx" },
    { "type": "custom", "skill_id": "skill_abc123", "version": "1" }
  ]
}
```

The first entry adds Anthropic's `xlsx` skill. The second points to the brewer's procedure by its skill ID, at version `"1"`, written as a string. The array takes up to 500 entries, with the two kinds mixed.